**When Claude Code ignores a plugin hint because of its position**

If a CLI prints its plugin recommendation in the middle of a line of other output, such as inside a log message, Claude Code disregards it. The recommendation counts only when it has a whole line to itself, with other text kept on separate lines. This placement rule applies to the `<claude-code-hint />` tag, the stderr marker CLIs use to suggest a plugin from one of Anthropic's official marketplaces.